Changing whether a Zoom Phone voicemail counts as read takes a PATCH request, the operation `updateVoicemailReadStatus`. Deleting the voicemail takes a DELETE request, `deleteVoicemail`, and looking up its details takes a GET, `getVoicemailDetails`. The Zoom plugin for Claude (anthropics/knowledge-work-plugins) shows in its Zoom Phone API inventory that these three tasks differ only by method. All of them identify the voicemail by its ID and share one path:

```
https://api.zoom.us/v2/phone/voice_mails/{voicemailId}
```